A communications assistant spends an afternoon on every on-brand template she builds. Her manager wants a number from a real organization before agreeing that an AI tool could give her that time back.

YMCA South Australia reported two relevant figures in its Claude case study. Branded template production fell from 2–3 hours to 20 minutes. More broadly, key users saved 10–15 hours per week with Claude across analysis, document production and communications. That weekly figure applies to key users, and the case study does not present it as an average for all of the organization's roughly 1,250 staff. It describes the recovered time as redirected from production work to strategy and community impact.